# Code Style, Environment, Testing, Workflow and Gotchas Compared

The templates.md reference of the claude-md-improver skill, in Anthropic's claude-md-management plugin, names eight sections that a CLAUDE.md file may contain: Commands, Architecture, Key Files, Code Style, Environment, Testing, Gotchas and Workflow. A project includes only the relevant ones, as not every section is needed. Five of them are written as bullet lists of conventions, settings or warnings, and each holds a different kind of information.

| Section | What it documents | Example placeholders |
|---|---|---|
| Code Style | Coding conventions specific to the project | `<convention>`, `<preference over alternative>` |
| Environment | Required environment variables and setup | `<VAR_NAME>`, `<setup step>` |
| Testing | Testing approach and commands | `<test command>`, `<testing convention or pattern>` |
| Workflow | Development workflow patterns | `<when to do X>`, `<preferred approach for Y>` |
| Gotchas | Non-obvious patterns, quirks and warnings | `<ordering dependency or prerequisite>`, `<common mistake to avoid>` |

Code Style and Workflow both record preferences. Code Style concerns how code is written, including which option the project favors over an alternative, whereas Workflow concerns when to take an action and the preferred approach to a task.

Environment pairs each required variable with its purpose under a "Required:" label and puts setup steps under "Setup:". Testing likewise pairs each test command with what it tests, then adds conventions or patterns.

Gotchas differs from the others in collecting warnings and quirks. Its first placeholder is `<non-obvious thing that causes issues>`, and the remaining two cover steps that must happen in a certain order or need a prerequisite, and mistakes that people commonly make.